**A colleague fixed `certificate signed by unknown authority` during MCP tunnel setup last month. Now our tunnel client logs it (Claude Enterprise). Do I follow the same steps?**

Mostly, with one different choice. In both situations you follow the forward proxy page, beginning at the step **Choose what the forward proxy inspects**. The paths split at **Continue the deployment**. Your error is in the tunnel client's log, so use the case for a running stack. The case for a failed setup applies when the same message comes from the setup component, which is what your colleague dealt with.